If the proxy in a Claude Enterprise MCP tunnel stack won't start after a configuration edit, look for an unrecognized key, because a single one stops `mcp-proxy` from starting. The smallest valid configuration contains `routes` alone, and `log_level` and the `upstream.*` fields can be left out. Two kinds of proxy are easy to confuse here. A forward proxy is a separate thing, and `routes`, `upstream.*` and `log_level` all belong to `mcp-proxy`.